**Q: My eval pass finished but there's no updated `trajectory/scores.tsv`. Did my runner forget a step?**

It didn't, because that file isn't the runner's job. In the `/claude-api hillclimb` loop for a Claude-powered app, the runner writes three things into the round directory `vN/`:

```
vN/results.jsonl               per-case results
vN/summary.json                the aggregate
vN/traces/<id>_rep<k>.json     every case's transcript
```

The report builder regenerates `trajectory/scores.tsv` from those files, and this holds for both the full and the lite report. Check that the three outputs are present, then run the report builder.